# How to set up Okta sign-in for a gateway in Claude Desktop on 3P

These steps fill in `inferenceGatewayOidc`, the Claude Desktop on 3P key (version 1.6889.0 and later) that names an external identity provider for gateway sign-in. The key is deprecated in favor of `inferenceIdpOidc` but keeps working, with no end date set.

1. **Register the app.** Create the desktop app registration as a public client that uses PKCE, and copy its OAuth client ID into the required `clientId` string.
2. **Point at the provider.** Set `issuer` to the HTTPS discovery URL with `/.well-known/openid-configuration` removed. If the `issuer` value inside the discovery document ends in a slash, end yours in a slash too. Without an issuer, supply the HTTPS endpoints `authorizationUrl` and `tokenUrl` as a pair.
3. **Fix the port.** With `redirectPort` unset, the app picks a free loopback port at each sign-in. Okta requires an exact port match, so set this integer and register `http://127.0.0.1:<port>/callback`, the browser-flow redirect URI for `inferenceGatewayOidcAuthFlow`.
4. **Choose the host.** `redirectHost` accepts `127.0.0.1` or `localhost`. Pick `localhost` only if the registered URI uses it, as in `http://localhost:<port>/callback`.
5. **Decide on scopes.** Leaving `scopes` unset makes the browser sign-in request `openid profile email offline_access`. In the default ID-token mode, a list you write yourself does not get `offline_access` added. Include it, or users sign in again whenever the token expires.

```json
{
  "inferenceCredentialKind": "interactive",
  "inferenceGatewayOidc": {
    "clientId": "<client-id>",
    "issuer": "https://<okta-issuer>",
    "redirectPort": 8400,
    "scopes": "openid profile email offline_access"
  }
}
```

With the example port above, the URI to register at Okta is `http://127.0.0.1:8400/callback`. Confirm that the gateway checks the token's audience (`aud`), or it will accept any token from your tenant.